A freelance architect named Tomás pays for Claude Max and shares a Slack workspace with four collaborators. He wants everyone to be able to mention Claude in the project channels, and he assumes that his subscription covers it.

The feature he has in mind is Claude Tag, which puts Claude to work in a team's Slack channels, and his plan doesn't include it. Claude Tag is offered on Team and Enterprise plans, on Anthropic's first-party service. None of the individual plans qualify: Free, Pro, Max and Ultra are all excluded. Third-party deployments are excluded as well.

To get it, Tomás starts a Team or Enterprise plan at claude.com/pricing. Once he holds the Owner role in that Claude organization, he can open `claude.ai/admin-settings/claude-tag` and click **Start setup**.